The TODO tracking agent is a Claude Agent SDK example, in TypeScript and Python, of structured outputs (validated JSON that matches a developer's JSON Schema) combined with tool use. It sends this prompt to `query()`:

```text
Find all TODO comments in this codebase and identify who added them
```

The prompt names no tools. The agent chooses Grep to search the codebase for TODO comments and Bash to run git commands that supply blame information for each one. It then returns the TODO comments and their authorship details together as one structured response that follows the schema.